A warehouse-inventory service asks people to pick a region in Claude before its connector connects. Its developer notices that newcomers are never offered a way to create an account on the spot.

The region picker is the likely cause. Sign-up from your connector, part of signing in with Claude (a Beta Service), normally offers a **Continue with Claude** dialog box. Claude skips it when the connector displays a form in Claude before connecting. A region picker, a field for a server URL, or another required field all count.

Two other connector conditions have the same effect. Someone who added the server as a custom connector sees no dialog box. Neither does someone whose connector button reads **Reconnect** or **Re-authorize**, which can happen after a failed connection. A developer retrying after an error should check the button's label.